**An app update in the middle of a Claude Science conversation**

A researcher keeps one conversation going in the Claude Science desktop app while the app updates. For some updates, the Compliance API then lists two local sessions for that Claude Enterprise user instead of one. Splits also occur in any local client whenever the user clears context or opens a new conversation. None of this signals a fault. Records of sessions on users' machines are divided neither by task nor by person; each record corresponds to one client session ID.